**I'm new to Claude plugins. If I add the JuzPost one, what do I actually get?**

You get five components. The JuzPost - Social Media Scheduler plugin for Claude includes one connector, two skills and two commands:

- The Juzpost connector connects to www.juzpost.com.
- The setup skill connects or reconnects JuzPost, picks the workspace and handles sign-in or access problems.
- The social-media-scheduler skill drafts, schedules and publishes social media posts with JuzPost.
- The `/post` command drafts and schedules one post from a short brief, with confirmation before it is scheduled.
- The `/queue` command shows scheduled, failed and draft posts, with the reason for any failure.

The marketplace listing offers the plugin through an "Add to Claude" link.